Version control is the wrong home for Terraform state in a project that manages Claude Platform resources with the Anthropic Terraform provider, so `.tfstate` files never go into a commit. State needs a protected remote backend instead, readable only by the pipeline that applies it. Examples that fit are S3 with a KMS key plus least-privilege IAM, GCS with a customer-managed key, and HCP Terraform.